# Code review: custom HTTP clients and cleanup in the Anthropic Python SDK

A pull request adds a batch script that calls the Claude API with the Anthropic Python SDK. `my_transport` is an `httpx2` transport object that the author built earlier in the script.

```python
import httpx2
from anthropic import Anthropic, DefaultHttpxClient

client = Anthropic(http_client=httpx2.Client())

proxied = client.with_options(
    http_client=DefaultHttpxClient(
        proxy="http://my.test.proxy.example.com",
        transport=my_transport,
    )
)
```

**Comment 1: replace the raw client.** `httpx2.Client()` comes from the right package, but `DefaultHttpxClient` is the class that preserves the SDK's defaults, such as timeouts and connection limits. Async code has the same rule: prefer `DefaultAsyncHttpxClient` to `httpx2.AsyncClient`.

**Comment 2: `with_options()` is a good fit.** Only some requests in this script need the proxy, and `client.with_options(http_client=DefaultHttpxClient(...))` is the way to customize the HTTP client per request.

**Comment 3: `my_transport` has no effect here.** Given both arguments, `DefaultHttpxClient` routes requests through the proxy and does not use the transport. Remove `transport` if the proxy is the goal, or remove `proxy` if the transport is.

**Comment 4: consider explicit cleanup.** The script never closes `client`. By default the SDK closes the underlying HTTP connections when the client is garbage collected. To choose the moment yourself, call `client.close()` or use a context manager, which closes the HTTP client when the block exits:

```python
with Anthropic(http_client=DefaultHttpxClient()) as client:
    message = client.messages.create(
        model="claude-opus-5-6",
        max_tokens=1024,
        messages=[{"role": "user", "content": "Hello, Claude"}],
    )
```